Kenji, a backend developer, asks Claude in a newly created Slack channel to review code in the payments repository. The session never starts, and Claude's message names that repository as not available or not configured.

In Claude Tag, a session start message naming a specific repository means the repository isn't granted for that channel. An admin opens the channel from the **Channels** tab under **Claude's access** at `claude.ai/admin-settings/claude-tag` and checks the **Claude's access** table. The repository can be added on the channel's page, inherited from its workspace or the **Slack** page, or held by a bundle that applies there. After granting it, test in a new thread, which picks up every configuration change. If it still fails, check at `claude.ai/admin-settings/source-control` that the owning organization shows **Connected** in the **GitHub** section. For GitHub Enterprise Server repositories, confirm the host is registered instead.